**I'm designing our session launcher. Which agent settings must be decided up front, and which can wait?**

Decide `model`, `system` and `skills` up front. Among the agent-configuration fields of a Claude Managed Agents session, only `tools` and `mcp_servers` can change after creation, through `sessions.update()` while the session is `idle`.

To run with a `model`, `system` or `skills` other than the agent's values, use the `agent_with_overrides` form at create time, shown here in Python:

```python
session = client.beta.sessions.create(
    agent={
        "type": "agent_with_overrides",
        "id": agent.id,
        "model": "claude-opus-5-6",
        "system": None,
    },
    environment_id=environment_id,
)
```

This session replaces the agent's model and clears its system prompt, and the stored agent stays as it was.